An in-house employment lawyer at a logistics company is setting up Anthropic's employment-legal plugin, from the claude-for-legal repository, and wonders how it will know where records of employees' time off are kept. The plugin's cold-start-interview skill settles that at the start of Part 3, the seed-documents stage, which takes about 3-4 minutes. Before requesting any documents, Claude asks whether the company has an HRIS, an HR system such as Workday, BambooHR, Rippling, ADP or another, that tracks employee leave, and whether legal has read access to it.

The answer is recorded in one of two ways. When legal can read the HRIS, Claude notes the system's name. It notes "manual" if the company has no HRIS, if legal lacks access to it, or if the HRIS has no leave tracking module. The result feeds the plugin's /leave-tracker and /log-leave skills.